**Q: I count five required environment variables for a Zoom Team Chat chatbot's credential check. Is five correct?**

Five is the number in `verify-setup.js`, the credential check in the Team Chat troubleshooting guide of the partner-built Zoom plugin (anthropics/knowledge-work-plugins):

```javascript
const required = [
  'ZOOM_CLIENT_ID',
  'ZOOM_CLIENT_SECRET',
  'ZOOM_BOT_JID',
  'ZOOM_VERIFICATION_TOKEN',
  'ZOOM_ACCOUNT_ID'
];
```

The script loads the environment with `require('dotenv').config()`, then reads each key from `process.env`. Any missing variable is reported as `❌ Missing:` followed by its name, and each one that is present is printed with the first 10 characters of its value. The Bot JID is the bot's identifier, in a format like `v1abc123xyz@xmpp.zoom.us`.